A logistics company condenses every carrier email and incident report into a few lines for dispatchers. The pilot covered one depot. The rollout covers all of them, around the clock, and the token bill has become a budget item.

For high-volume production workloads on the Claude API, the suggested model is `claude-sonnet-5-6`. It costs $2.00 per 1M input tokens and $10.00 per 1M output tokens. The general default, `claude-opus-5-6`, costs $4.00 and $20.00, so the same token counts come to half the price on Sonnet. In the Python SDK the switch is the `model` string:

```python
standard_response = client.messages.create(
    model="claude-sonnet-5-6",
    max_tokens=16000,
    messages=[{"role": "user", "content": "Summarize this document"}]
)
```

The cheaper `claude-haiku-5-5` is meant only for simple, speed-critical tasks. For most tasks outside the bulk pipeline, `claude-opus-5-6` remains the default.